To get an inventory valuation as of month end, with a summary of the biggest movers, an e-commerce merchant can ask Claude to run the report. Long output is handled by paging through the results, and the ability is not limited to inventory valuation: it extends to every built-in report in the merchant's ERP. This is what the Claude marketplace listing states for the Fulfil connector, which links Claude to the Fulfil ERP.